**Capabilities tab: setting scanning for a Claude Enterprise custom role**

The **Capabilities** tab of a custom role in Claude Enterprise holds the **Skill and plugin security scanning** capability, which decides whether members with that role have their own skill and plugin uploads and edits checked for misuse. To reach it, go to **Organization settings > Roles** at claude.ai/admin-settings/roles, open the role, and select **Capabilities**. Turn the capability on or off there. A member with none of their custom roles carrying the capability uploads and edits without a scan.